**Q: Okay, I've got `@anthropic-ai/sdk` installed and an empty TypeScript file staring at me. What do I type to send Claude a prompt and log whatever comes back?**

With the Anthropic TypeScript SDK, you import the default export, construct a client, and await `client.messages.create`:

```typescript
import Anthropic from "@anthropic-ai/sdk";

const client = new Anthropic();

const message = await client.messages.create({
  model: "claude-opus-5-6",
  max_tokens: 1000,
  messages: [{ role: "user", content: "Suggest a name for a bakery." }]
});

for (const block of message.content) {
  if (block.type === "text") {
    console.log(block.text);
  }
}
```

The parameter is written `max_tokens`, with an underscore, even in TypeScript. The reply arrives as content blocks in `message.content`, so the loop logs `block.text` only where `block.type` equals `"text"`. The client picks up `ANTHROPIC_API_KEY` or your `ant auth login` credentials automatically.